**Worked example: When is a Claude Cowork scheduled task run deleted?**

As announced in the Claude changelog on December 8, 2026, custom data retention on Claude Enterprise plans applies to most, though not all, Claude Cowork scheduled task runs. The three cases below show how an organization's settings decide the fate of a covered run.

*Case 1: the chat period is shorter.* An organization keeps chats for less time than its retention period for all data. A covered scheduled task run follows the chat retention period, because that is the setting runs are normally deleted under.

*Case 2: the all-data period is shorter.* Another organization has a retention period for all data that is shorter than its chat retention period. Here the all-data period decides when the covered run is deleted.

*Case 3: two runs, different last activity.* Two covered runs belong to the same organization, and one was last active a week after the other. Since the clock starts at each run's last activity, the retention period of the more recently active run ends a week later.

The outcome is the same in all three cases once the applicable period has ended: the run, its transcripts and its workspace files are permanently deleted.

To change the periods used in these calculations, an Owner or Primary Owner opens Organization settings > Data and Privacy and sets the chat retention period or the retention period for all data. The Help Center describes in more detail what gets deleted.